**Decision guide: does the Convex plugin fit your Claude Code project?**

Three questions help a developer compare a project against the Convex plugin listed in the Claude plugin marketplace on claude.com.

**Does the work fall within the plugin's stated scope?**
The marketplace listing names the areas that the plugin covers. A task fits that description if it involves any of the following:

- backend development
- schema design
- real-time features
- auth
- file storage
- scheduled jobs
- AI agents

A developer who plans to design a schema, add file storage and set up a scheduled job, for example, would find all three tasks on that list.

**Which bundled component matches the need?**
For writing code, the plugin includes `convex-expert`, a subagent (a helper agent assigned to a particular job). For errors that surface while code runs, it includes a runtime-error monitor. The bundle also contains Convex skills and MCP access; MCP is short for Model Context Protocol. All four belong to the same plugin.

**Who makes it, and for which tool?**
Convex makes the plugin, and the listing describes it as the official Convex plugin for Claude Code. A developer who wants the plugin that comes from Convex itself is looking at the right entry, and a "View source" link on the listing leads to the plugin's source.